**Which workspace should I pick for our first customer-managed key on Claude Platform on AWS: the busy one we already have, or a fresh one?**

A fresh one is ideal. Attaching a customer-managed encryption key (CMEK) doesn't move what the workspace already holds: that existing data remains under Anthropic's key. Starting with a new workspace avoids having earlier data left behind that way.

Two firm requirements apply to whichever workspace you choose. It can't already have a key attached, and it can't be the Default Workspace. So your busy workspace is eligible only if it meets both, and even then its current data stays under Anthropic's key.